"Try it" is the testing step of Claude 3D Builds, Anthropic's beta feature for designing 3D models with Claude. In this step a user can see how a design behaves in a simulation, or run a stress test that gives an early estimate of where a part might bend or break. Anthropic attaches a warning: "It's an estimate, so test anything that holds weight or affects safety in real life too."